Keeping prompts and outputs inside a company's own Amazon Web Services (AWS) boundary is possible with the Claude desktop app. The company does it by pointing the app at its own Amazon Bedrock. Anthropic refers to this deployment as Claude Desktop on Amazon Bedrock, and its on-demand webinar "Enterprise Transformation with Claude on AWS: Paths to Production" includes it among the ways to bring Claude into production on AWS.